An IT administrator at a regional hospital supply distributor is reviewing the logs of a server that receives notifications from Zoom. A colleague asked her which parts of each incoming request can be used to tell a real one from a forged one.

The webhook verification reference in the partner-built Zoom plugin, found in the anthropics/knowledge-work-plugins repository, names two HTTP headers used for signature verification:

| Header | What it holds |
|---|---|
| `x-zm-signature` | The request signature |
| `x-zm-request-timestamp` | The request timestamp |

In Node.js, the plugin's example reads them like this:

```javascript
const signature = req.headers['x-zm-signature'];
const timestamp = req.headers['x-zm-request-timestamp'];
```

Both matter to the check. The timestamp goes into the message that the server hashes, and the signature is the value the server compares its own result against.